On Claude Models on Google Cloud (Google managed), three otherwise retired models are still available: Claude Opus 4.1, Opus 4 and Sonnet 4. Bedrock also keeps Opus 4.1, and Amazon Bedrock (bedrock-runtime) is the only place left for Sonnet 4.5. Per million tokens, the two Sonnet models charge $0.30 for cache hits, $3.75 and $6 for 5-minute and 1-hour writes, $3 input and $15 output. The two Opus models charge $1.50, $18.75, $30, $15 and $75. These are their prompt caching prices.